Three hedging words, "might", "could" and "possibly", are to be avoided in an initiation report so that the prose stays precise. Six companion habits go with that one: put the key information first, lead with numbers and metrics, give concrete examples, present facts while acknowledging risks, back clearly stated views with evidence, and write in the active voice ("We estimate revenue will reach $500M"). Together these make up the seven professional writing standards that Anthropic's initiating-coverage skill sets for Task 5, Report Assembly, in the equity-research plugin of the anthropics/financial-services GitHub repository.